**Workshop handout, session one: getting oriented with Claude on Apple platforms**

*Bring with you:* Xcode 27 (beta) and a target on iOS 27, macOS 27, visionOS 27 or watchOS 27, all of which are in beta. App Attest does not work in the Simulator, so Simulator users need a Developer API key scoped to one workspace, for development only.

**Part 1: run something that already works.** Claude for Foundation Models is the Swift package that plugs Claude into Apple's Foundation Models framework. Open https://github.com/anthropics/ClaudeForFoundationModels. That one repository holds the package's source, a runnable example and the issue tracker. Start from the example, then add the package to your own project:

```swift
dependencies: [
  .package(url: "https://github.com/anthropics/ClaudeForFoundationModels.git", from: "0.1.0")
]
```

**Part 2: sort the names.** Read this snippet, where `session` is a `LanguageModelSession`:

```swift
let stream = session.streamResponse(to: "Summarize today's top science stories.")
for try await partial in stream {
  print(partial.content)
}
```

The session type is Apple's. So are `@Generable`, `Transcript` and `Tool`, which later sessions cover. To learn how any of them behaves, go to https://developer.apple.com/documentation/foundationmodels. Names such as `ClaudeLanguageModel`, `ClaudeModel` and `AuthMode` come from the package.

**Part 3: set expectations.** Participants usually ask which Claude model offers a non-beta version of this integration. There is none: Apple Foundation Models support is in beta on every model. Its availability on the Claude API is through the Messages API, with beta status, and it covers all models. Expect that APIs might change while the beta lasts.